The `managed-agents-2026-04-01` header is the standard beta header of Claude Managed Agents, Anthropic's fully managed harness for running Claude as an autonomous agent. Three features entered beta under this same header. Memory for Claude Managed Agents came first, on April 23, 2026. Multiagent orchestration and Outcomes followed together on May 6, 2026.